`system` and `tools`, the prompt and tool list of a Claude API request, need to match what the compaction request had while a conversation under on-demand compaction (beta `compact-2026-09-04`) still holds kept turns, meaning turns left unsummarized after the `compaction` block. Altering either field can invalidate the thinking in those turns and has no other effect. A `defer_loading: true` tool that nothing has referenced is exempt. To alter them with no thinking lost, compact the whole conversation so that no turns are kept, then send the new values on the next request.